Priya, a freelance mobile developer, has an Android app that should open video meetings inside its own screens. It fails somewhere, and she wants a short checklist before she spends an afternoon in the logs.

The partner-built Zoom plugin for Claude, which helps plan, build and debug Zoom integrations, includes one. It is titled "Meeting SDK Android 5-Minute Preflight Runbook" and lives in the GitHub repository anthropics/knowledge-work-plugins:

```
partner-built/zoom-plugin/skills/meeting-sdk/android/RUNBOOK.md
```

Its opening instruction is "Use this before deep debugging." The checks cover the integration surface, credentials, lifecycle order, event handling and cleanup of a Zoom Meeting SDK integration on Android. They are followed by quick probes and a decision tree that maps common symptoms to likely causes. Priya can work through these first and dig deeper only if they all pass.